`bound to a different conversation` is wording in a 400 message from Claude API on-demand compaction (beta `compact-2026-09-04`). On a model with preserved thinking, it means a thinking block in the compaction request failed the prefix check. Handle that error in code, then compact. A separate 400 occurs when the last `assistant` turn ends in a tool call that has no result yet; send that turn's tool results first, and compact afterward.